An embroidery shop prepares stitch files in an installed design program. A recorded macro opens each customer logo and exports it, but the macro clicks fixed screen positions and fails whenever a dialog appears somewhere new. The shop's developer wants an agent that looks at the screen before acting.

For work on a desktop, Claude Platform offers the computer use tool. Claude receives screenshots of the desktop and uses the mouse and keyboard, so it can operate an application that has no programmatic interface. The browser use tool, by contrast, is aimed at webpages.

To run it, use the computer toolset class, which is in beta in Anthropic's Python and TypeScript SDKs. The developer provides the desktop and a driver that operates it, starting from a provider's driver where one fits. The SDK runs the configured checks, and its tool runner can handle the agentic loop.